Thousands of weather-station logs arrive each week at an agricultural analytics startup, and someone has to find the ones with malformed timestamps, fix them, and rerun a validation script. Until now a developer has pasted snippets into a chat window and copied the corrections back by hand.

Two built-in tool groups in Claude Managed Agents (beta) cover this loop. The file operations tools read, write, edit, glob, and grep files in the sandbox, so Claude can glob for the log files, grep for the bad pattern, and edit the matching lines. The Bash tool runs shell commands in the same sandbox, so Claude can launch the validation script afterward. The sandbox is where a session runs. It is set by the environment configuration, and it is either an Anthropic-managed cloud sandbox or a self-hosted sandbox on your own infrastructure.